**Changing instructions, tools or effort mid-conversation**

Editing top-level `system`, `tools` or `effort` during a Claude API conversation invalidates cached content. Placing the change after the cached prefix leaves that prefix intact. Support has to be checked separately for each kind of change: Claude Fable 5, for example, accepts new instructions this way (no beta header) and tool additions or removals (beta `mid-conversation-tool-changes-2026-07-01` or `inline-tools-2026-09-15`), yet is not among the models with the effort form (beta `mid-conversation-output-config-2026-07-01`). The vehicle in all three cases is a system message inside `messages[]`:

```json
{"role": "system", "content": "<new instructions>"}
```